**The cost of a quick script against a file-defined agent**

A one-off script looks like the fastest way to try a newly released Claude model on a production agent. For a Claude Managed Agents (beta) agent that is managed from a file through the `ant` CLI, that shortcut blocks later work: after an update made outside the file, the next apply run refuses to start. The new model ID and its settings belong in the `model` object of the agent's file. The command with this rule is `ant apply`.